**Turning away a session so no other runner picks it up**

*Some people shouldn't be running Claude Code sessions on our self-hosted environment until they've requested access. How do I reject them outright?*

Exit with status `108` from the `checkout` lifecycle hook, the script that replaces the runner's clone step. This needs Claude Code v2.1.330 or later, and it refuses the session without other runners trying it:

```bash
your-access-check || { echo "Request access first" >&2; exit 108; }
```

The session fails with `A script of this self-hosted environment refused the session`. The user is shown the tail of the hook's stderr, so no secrets belong there. Note one gap: a repository added mid-session bypasses the hook until the session resumes. Self-hosted environments are in public beta on Team and Enterprise plans.